**Choosing a default installation setting for an organization's marketplace**

An administrator of a Claude Enterprise organization who wants one installation default for a whole plugin marketplace sends a POST request to `/v1/organizations/plugin_marketplaces/{marketplace_id}`. The target has to be one of the organization's own marketplaces. Pointing the request at a marketplace that is personal to a member gets a 403 response. This Claude API call is named Update Plugin Marketplace and is part of the Plugins API, which is closed to Claude Platform (Claude Console) organizations and to those with HIPAA readiness enabled.